Marta inherited a fitness-log widget whose users run it on claude.ai on the web and on Claude iOS. It is an MCP App with a custom `postMessage` bridge that ignores incoming host requests, and she needs to know whether that is an urgent bug before the next release.

On those two hosts it isn't. The requests in question are `ping`, a liveness check, and `ui/resource-teardown`, the host's request that a widget clean up before unmount. claude.ai on the web sends neither to widgets. Claude iOS sends `ui/resource-teardown` only when the user navigates away from the conversation. A bridge that ignores them therefore loses nothing on those hosts.

That conclusion covers only those hosts. The `App` class from the `@modelcontextprotocol/ext-apps` SDK handles the full host request surface and remains the recommended choice for production.